A weather-data company hosts Claude's sandbox in its own machine room. Its network lead has spent a week writing rules about which hosts Claude may call from Slack, and she now wants to know what enforces them.

Those rules are domain entries in a Claude Tag Bundle, and Agent Proxy enforces them. Agent Proxy is Claude Tag's network layer: when Claude runs `curl` against a host, it lets the request through on a matching allow entry and refuses it on a matching block entry. Entries need that layer to take effect. A self-hosted environment might bypass Agent Proxy, so the Bundle's allow and block entries might not govern its traffic. She should confirm whether the sandbox's requests pass through Agent Proxy before relying on them.

The Claude Tag API, which manages domain entries, is in beta (header `experimental-claude-tag-2026-10-21`) for Claude Enterprise organizations only.